**Q: We moved self-hosted Claude Managed Agents from Docker Compose to Kubernetes. Do idle session volumes still disappear after 7 days?**

The 7-day rule belongs to Docker Compose. On Kubernetes, a session's volume stays until one of two things happens: the session ends, or it passes an idle limit that you set.

The volume in question is the `/workspace` volume that each session has for the agent's files. A sandbox stopping because its session is idle doesn't remove that volume, and the next sandbox finds the same files. If you want idle sessions on Kubernetes to give up their volumes after some period, set the idle limit yourself.